**Q: Most assignment clauses read about the same. Surely a tabular-review sub-agent that sees the heading can fill in the standard wording and mark the cell answered?**

It is told not to. Before a sub-agent returns `state: answered`, the tabular-review skill in the corporate-legal plugin of Anthropic's claude-for-legal repository requires the `quote` to be a character-for-character copy of contiguous text from the reviewed document, retrievable at the cited `location`. Four shortcuts are forbidden: composing a quote from a heading plus standard boilerplate expected to be there, paraphrasing and calling it verbatim, reconstructing a quote from memory of how such clauses "usually" read, and filling gaps by ellipsis-stitching across non-contiguous text. The skill describes the verbatim rule as "mechanical, not exhortation."